**Does the claude-code-action code of conduct stop at the repository? I figured whatever happens at a meetup or on social media is outside it.**

Not entirely. The Code of Conduct of Anthropic's anthropics/claude-code-action repository applies within all community spaces, and it also applies when an individual is officially representing the community in public spaces. The condition for public spaces is official representation. Three examples are given: using an official e-mail address, posting via an official social media account, and acting as an appointed representative at an online or offline event. A person appointed to represent the community at an in-person event is therefore bound by the code while doing so.